Losing the connection during a live text preview does not lose the agent's reply in Claude Managed Agents (beta). The incremental fragments, called event deltas, are not sent again, but buffered events emitted while the client was away can be found in the session's event history. If the `agent.message` that the preview was waiting on came out during the gap, it is in that list with its complete text. Reopening the stream and listing the event history make up the reconnect procedure.